`vault.created`, `vault.archived` and `vault.deleted` are the Claude Managed Agents webhook types for vaults, which hold credentials. The credentials have a matching set: `vault_credential.created`, `vault_credential.archived` and `vault_credential.deleted`. A credential's archive event fires when it is archived directly or via vault archival, and its delete event fires when it is deleted directly or via vault deletion. Deleting a vault therefore emits `vault.deleted` plus one `vault_credential.deleted` per underlying credential.